**What exactly do I rename and copy to bring back the old Claude for M365 store on Windows?**

With every Office app closed, go to the `Default\IndexedDB` folder that Office uses now. If a name there already ends in `.bak`, stop. Otherwise, add `.bak` to each of these folders that exists:

* `https_pivot.claude.ai_0.indexeddb.leveldb`
* `https_pivot.claude.ai_0.indexeddb.blob`
* `https_pivot.claude.ai_0`

Confirm that every rename worked before you copy anything. If one fails, remove `.bak` from the folders you just renamed and stop there.

Once all the renames have succeeded, copy the earlier store's `.leveldb` and `.blob` folders in under their original names. The earlier store is the one last written just before the history stopped appearing. Renaming the current folders instead of replacing them is what lets you undo the swap later.